**Two directories under /mnt/session: which is which?**

*I keep mixing up the uploads and outputs folders in Claude Managed Agents. Can someone give me a rule I'll remember?*

Go by direction of travel. `/mnt/session/uploads/` is inbound: files that you uploaded through the Files API and attached to the session appear there, mounted read-only. `/mnt/session/outputs/` is outbound: the agent writes files into it, and the Files API captures them automatically so that your application can list and download them afterwards.

The outbound half has an exception. A self-hosted sandbox, where tools execute in a container on your own infrastructure instead of Anthropic's, has no `/mnt/session/outputs/` directory.